During a cleanup of a music-mastering service's backend, a contractor finds the dated string `managed-agents-2026-04-01` attached to requests and flags it as leftover clutter. The service's assistant discusses mixes with musicians while long audio jobs process.

The string is a beta header and has to stay. On Claude Platform, beta headers let you access experimental features and new model capabilities before they become part of the standard API. The assistant depends on such a feature: async tools in Claude Managed Agents, which let an agent keep working and responding while its tool calls run. Async tools are in beta on select models, and `managed-agents-2026-04-01` is their required header.

The header works together with a session setting, `async_tools` set to `{"type": "enabled"}` at creation. The contractor should leave both in place and add a comment that explains the header's purpose.